Setting a page size does not shorten the result of `GET /v1/organizations/federation_rules/{federation_rule_id}/workspaces` in the Claude API. All enablements come back together, regardless of the requested number of results per page. The optional parameter meant for that number, defined with a range of 1 to 100 and a default of 20, is `limit`. List Federation Rule Workspaces accepts it but ignores it.